**Which headers does the Claude API's Run Deployment Now endpoint take, and what are their types?**

Three headers are listed for the beta endpoint `POST /v1/deployments/{deployment_id}/run`, and each is marked optional:

- `anthropic-version`, a string.
- `anthropic-beta`, an array of `AnthropicBeta` values.
- `anthropic-workspace-id`, a string.

Although all three are optional in the endpoint's definition, the reference example requests do send two of them, as `anthropic-version: 2026-10-21` and `anthropic-beta: managed-agents-2026-04-01`. The third, `anthropic-workspace-id`, appears in the example for Claude Platform on AWS, where it carries the value of `$ANTHROPIC_AWS_WORKSPACE_ID`.